**Q: I'm adding error handling for updating plugin marketplace defaults in the Claude API. Is the HTTP status all I get, or is there something more specific to branch on?**

There is a specific code. The Update Plugin Marketplace endpoint (`POST /v1/organizations/plugin_marketplaces/{marketplace_id}`) can return `sandbox_egress_restricted` with HTTP status 403, and you read it from `error.details.error_code` in the response body. Check that field instead of relying on the status alone, because trying to update a member's personal marketplace also yields a 403. Your handler should cover the general HTTP errors as well, since any method can return those. This endpoint belongs to the Plugins API, which is available to Claude Enterprise organizations only and not to those with HIPAA readiness enabled.